A documentary editor has hours of interview and location footage and keeps losing time scrubbing through it to find particular moments. She wonders whether the Claude plugin marketplace has anything built for working with video.

It does: the TwelveLabs plugin, listed at claude.com/marketplace/plugins/twelvelabs. The listing describes it as a "TwelveLabs video AI integration" and marks it as Anthropic verified. The plugin covers three tasks, which are indexing videos, searching them, and analyzing them. All three rely on TwelveLabs' multimodal AI platform, where "multimodal" means working across more than one kind of input.

Those tasks match the editor's problem. Indexing applies to her collection of footage, search addresses the hunt for specific moments, and analysis applies to examining the videos themselves. To find it, she looks for the plugin named TwelveLabs in the Claude marketplace.